Filling in a web form, reading what a page says and moving between tabs are all jobs that never leave the browser. When a whole task is like that, operating a full desktop with computer use is not the closest match that Claude Platform offers. The better arrangement has the application control a browser and hand Claude screenshots or page state, which is how the browser use tool works.